Unreadable tags on a local session (a session run on a user's machine) make a Compliance API request fail with status 503. A client recovers by backing off exponentially, treating the seconds in the `retry-after` header as the shortest allowed wait, and resending with an unchanged `page` cursor. The type is `overloaded_error`, shared with other local session 503s, so identify this one by the message that begins "The tags of one or more sessions can't be read right now."